`max_iterations: 5` raises the iteration limit of a Claude Managed Agents (beta) outcome above its default. An outcome is a deliverable that the harness grades against a rubric while the agent revises it, and it is defined by a `user.define_outcome` event. The field is optional: omitted, it is 3. Its highest permitted value is 20. In the TypeScript SDK it sits beside `description` and `rubric`:

```typescript
{
  type: "user.define_outcome",
  description: "Write a competitor-pricing report as report.md",
  rubric: { type: "text", content: "- No placeholder text, TODOs, or empty sections remain" },
  max_iterations: 5, // optional; default 3, max 20
}
```